**Refresh apt after adding Anthropic's repository for Claude Desktop**

A newly added repository stays invisible to `apt install` until the package lists are refreshed. For the Claude desktop app on Ubuntu or Debian, a beta on Linux, this means `sudo apt update` has to run after Anthropic's apt repository is added. Going straight to `sudo apt install claude-desktop` leaves apt unaware of the repository, and the install fails with `E: Unable to locate package claude-desktop`.